**Q: Claude Agent SDK research agent in claude-cookbooks: just web search plus file reading, right?**

Right. The architecture diagram for the research agent in the anthropics/claude-cookbooks repository lists exactly two tools. One is WebSearch, and the other is Read, whose node is labeled "Read Files/Images" because it covers both files and images. In the Mermaid source of `claude_agent_sdk/research_agent/architecture_diagram.md`, both branch from a shared Tools node that the Research Agent calls:

```mermaid
graph TD
    Agent --> Tools[Tools]

    Tools --> WebSearch[WebSearch]
    Tools --> Read[Read Files/Images]
```

No third tool appears anywhere in the diagram.